**Q: Any way to put hard limits on Claude Code GitHub Action runs? Worried about a job looping all night.**

There are three controls for capping how much work the action does, and they reduce both Actions minutes and token spend. One belongs to Claude Code: pass `--max-turns` through the `claude_args` input, which forwards CLI arguments, to limit the number of iterations.

```yaml
- uses: anthropics/claude-code-action@v1
  with:
    anthropic_api_key: ${{ secrets.ANTHROPIC_API_KEY }}
    claude_args: "--max-turns 5"
```

The other two are set on the GitHub side. A workflow-level timeout protects you from runaway jobs, which covers your all-night scenario. GitHub's concurrency controls restrict how many runs can go in parallel.